Porting code from Claude Models on Google Cloud (Google managed) to Claude Models on Google Cloud (Anthropic managed) includes replacing the Anthropic SDK client with its match. Where the code has `AnthropicVertex`, the match is `AnthropicGoogleCloud`. The PHP, C# and Ruby SDKs spell the replacement this way:

```text
PHP:   Anthropic\Vertex\Client  ->  Anthropic\GoogleCloud\Client
C#:    AnthropicVertexClient    ->  AnthropicGoogleCloudClient
Ruby:  Anthropic::VertexClient  ->  Anthropic::GoogleCloudClient
```